Claude for Intune is a separate App Store app from the standard Claude app, offered to Enterprise plan organizations that use Microsoft Intune on iOS or iPadOS 18.0 or later. It is the app to which the organization's Intune app-protection policies apply. Wherever the organization requires Intune protection, admins should tell employees to install Claude for Intune rather than the standard Claude app, on managed iPhones and iPads and on employee-owned ones alike. The App Store lists it as "Claude Intune."